**A tutorial told me to use the HTTP+SSE transport for my new remote MCP server. Still good advice?**

It is out of date. The HTTP+SSE transport, which uses Server-Sent Events (SSE), belongs to Model Context Protocol (MCP) version 2024-11-05 and has been deprecated since protocol version `2025-03-26`, the version that introduced Streamable HTTP as its replacement. As of revision 2026-07-28 it is classified as Deprecated under MCP's feature lifecycle policy (SEP-2596).

New implementations SHOULD NOT adopt HTTP+SSE, so build your server on Streamable HTTP. Existing implementations SHOULD migrate to Streamable HTTP as well. The old transport is eligible for removal in a future revision of the specification.